Runway expects its Claude-powered Runway Agent to get better with every advance in media models, the generative models that produce video, images and audio, including those Runway builds itself. The company points to two kinds of progress. As models get faster, it expects the agent to become more of a live collaborator that creates a shot in seconds, so users can try an idea and change direction on the spot. As models hold the same character, product or style across every shot, it expects the agent to take on bigger work.